`http_client=DefaultHttpxClient(...)` is the way to customize proxies or transports in the Anthropic Python SDK while preserving its default configuration, such as timeouts and connection limits. Use `DefaultHttpxClient` instead of a raw `httpx2.Client`, and `DefaultAsyncHttpxClient` instead of a raw `httpx2.AsyncClient`. The argument is accepted by the constructor, shown below, and per request by `client.with_options(http_client=DefaultHttpxClient(...))`.

```python
from anthropic import Anthropic, DefaultHttpxClient

client = Anthropic(
    http_client=DefaultHttpxClient(
        proxy="http://my.test.proxy.example.com",
    ),
)
```